Noor trains lawyers on new tools, and her next class includes a privacy counsel, a product counsel, a solo practitioner and an attorney who writes his own automations. She wants to tell each one what setup will suggest. The Legal Builder Hub plugin's cold-start interview maps each profile to a starter pack, the first set of skills it recommends.

Privacy counsel are pointed to the privacy-legal plugin plus any community DPA/PIA skills. Product counsel get the product-legal plugin plus community marketing-review skills. Solo lawyers and small teams are steered to everything lightweight, with triage skills preferred over full review skills. Builders, the users who write their own skills, get the raw registries and the skills-qa framework, because they will build and validate their own. Each attendee can see the recommendation by running `/legal-builder-hub:cold-start-interview`.